**Reading the addresses: where Anthropic keeps material on Claude Opus 4.8**

Reference material for Claude Opus 4.8, a legacy model released May 28, 2026, is spread over two hosts, and the host name is a useful clue to what a link holds.

On platform.claude.com, under the path `/docs/en/about-claude/`, are pages that cover Claude models in general. The Pricing page, https://platform.claude.com/docs/en/about-claude/pricing, is the full price list. It includes the discount for batch requests and the rates for prompt caching. A developer who already knows that Claude Opus 4.8 costs $5 per million input tokens and $25 per million output tokens goes there for the remaining figures. Caching rates deserve the lookup, because the price of a cache read differs from model to model.

One level deeper is "Model IDs and versioning", at https://platform.claude.com/docs/en/about-claude/models/model-ids-and-versions. This document covers three things together: model IDs (such as `claude-opus-4-8` on the Claude API), aliases and pinned snapshots, and it describes how each of them works.

The second host is www.anthropic.com, the home of the Claude Opus 4.8 system card. Someone browsing the platform.claude.com paths for the card itself will have to leave that site, since its address is https://www.anthropic.com/claude-opus-4-8-system-card. The card serves a reader who wants to examine how Claude Opus 4.8 was evaluated for safety. It has a second subject too: the deployment decisions made for the model are recorded in it.

| Host | Document | Subject |
| :-- | :-- | :-- |
| platform.claude.com | Pricing | Prices, batch discount, caching rates |
| platform.claude.com | Model IDs and versioning | IDs, aliases, pinned snapshots |
| www.anthropic.com | System card | Safety evaluations, deployment decisions |